Every time a client signs, the agency where Oskar works opens a fresh Slack channel. He wants his onboarding script to ready each one for Claude, with its configuration in place, instead of leaving that to be done by hand.

The beta Claude Tag API has an endpoint for this, Set Up Slack Channel:

```
POST /v1/organizations/claude_tag/slack_channels
```

It sets a Slack channel up for Claude Tag and returns the channel with its identifier, which starts with `slch_`. The request may include `settings`, and when it does, they are applied as an update applies them. Oskar can thus set up and configure a channel in one call, or leave `settings` out and configure later. His script saves the returned identifier, because the endpoints that get, update or remove a channel take it in their path.